"Can we have the expense tool working by Monday?" asks the finance lead at a small consultancy. Everyone who will use the tool is a member of the firm's Claude Console organization, and the developer worries that an approval queue will eat the weekend.

No queue applies here. A Sign in with Claude OAuth app (a beta feature) that only your organization's members use needs no review to go live. Open the app's **Settings** tab in the Claude Console, select your organization under **Who can link**, and save. The status then reads **Active**, and nobody outside the organization can sign in.

Members can also keep signing in while a later change to the app is under review. One caution matters for future plans: opening the app to other people later can stop members from signing in until Anthropic approves it.